Calling `client.WithOptions(...)` in Anthropic's C# SDK yields a second Claude API client built from the first. Its argument is a lambda that receives the current options and uses a `with` expression to supply other values, such as `ExtraHeaders`. The client it was called on is not modified and keeps sending its own headers.

```csharp
var otherWorkspace = client.WithOptions(options => options with
{
    ExtraHeaders = new Dictionary<string, string> { ["anthropic-workspace-id"] = "wrkspc_other" },
});
```